**Homework before committing to a model backend**

Gaps in capability on a self-hosted Claude Managed Agents server sometimes pass without any error, so research belongs before the decision. Look up whether the candidate supports the web tools, region pinning, model fallback, fast mode, and async tools your agents use. Read the provider's own documentation, since model and region can change the answer, and consult the risk detection availability details when risk detection is part of the plan. All of this follows from one value, `inference.provider`.